**Q: I'm building a Zoom integration with Claude. Is there something in Anthropic's plugin repo that tells me which OAuth permission each Zoom API call needs?**

Yes. The Zoom plugin, kept under `partner-built/zoom-plugin` in Anthropic's knowledge-work-plugins GitHub repository, has an OAuth skill with a reference file at `skills/oauth/references/granular-scopes.md`. The file is a set of tables that pair each Zoom API endpoint with the granular OAuth scopes it needs. One row, for example, pairs "Get a Managed Room" with `crc:read:room:admin`, and another pairs "Create an address book" with `contact_center:write:address_book:admin`. At its top, the file cites Zoom's own page, https://developers.zoom.us/docs/integrations/oauth-scopes-granular/, as where the mapping comes from.